**I'd love to try upcoming MCP spec changes in an SDK before they're officially out. Is there a point when that becomes possible?**

Yes, the SDK beta milestone. SEP-3398, the Model Context Protocol process proposal accepted on 2026-10-14, schedules betas of the Tier 1 SDKs for 1.5 months before a specification release, and they are published for ecosystem testing. Tier 1 is the level in MCP's SDK tiering policy that is expected to support a specification before its release. The milestone names Tier 1 SDKs only. SDK implementation of a proposal begins after the proposal is accepted. The published release calendar for the cycle gives the exact beta date, since 1.5 months is a planning target.